Keeping a Java class name while presenting a different tool name to Claude takes one annotation. A class called `GetWeather` would normally become the tool `get_weather`, because the Anthropic Java SDK converts class names to snake case. To call the tool `current_weather`, the developer supplies that string, which the SDK uses exactly as typed, in `@JsonTypeName` on the class.

```java
@JsonTypeName("current_weather")
static class GetWeather {
    public String location;
}
```